A small brewery tracks fermentation tanks with its own sensor service, and its developer wants Claude to fetch a tank's temperature on request. She also wonders whether picking a different model would rule this out. It would not: custom tools, meaning functions that you define and your own code runs, are available on every Claude model.

The wiring depends on the API. With the Messages API, she lists the tool in the request's `tools` parameter, Claude's response contains `tool_use` blocks, and she sends results back as `tool_result` blocks. With Managed Agents, she declares the tool on the agent with `type` `"custom"`, and calls and results travel as events. A Messages API definition looks like this:

```json
{
  "name": "get_tank_temperature",
  "description": "Get the current temperature of one fermentation tank",
  "input_schema": {
    "type": "object",
    "properties": {
      "tank_id": {"type": "string", "description": "The label on the tank"}
    },
    "required": ["tank_id"]
  }
}
```